Generation Metadata is the first block under the title in the guideline template of the Brand Voice plugin, a Tribe AI plugin for Claude Cowork. It records the created date, a version number that is incremented from the previous one when updating, and the date of the previous version it replaces, if applicable. It also lists the documents and conversations analyzed, counts documents processed and conversations analyzed, notes Yes or No for whether a discovery report was used, and rates overall confidence as High, Medium or Low.